`blocks_removed` is the kind for both `rolling_truncation` and `tail_kept`, two preserved-thinking breaks on the Claude API in which history before replayed `thinking` blocks was cut. The fate of the first message tells them apart. In `rolling_truncation` the oldest turns go whole, `prefix_diff.py` prints `messages[0..k] removed`, and the code resembles the Python slice `messages[-N:]`. In `tail_kept`, `messages[0]` stays, the newest turns are resent verbatim, and the line reads `messages[i..j] removed`; keep-tail compaction or keep-first truncation is behind it.